Of the people who began using Ravi's language-learning app in a given month, how many were still active one and three months later?

The cohort retention pattern in the `sql-queries` skill of Anthropic's data plugin answers that. A cohort is the group of users whose first activity falls in the same month.

```sql
WITH cohorts AS (
    SELECT
        user_id,
        DATE_TRUNC('month', first_activity_date) as cohort_month
    FROM users
),
activity AS (
    SELECT
        user_id,
        DATE_TRUNC('month', activity_date) as activity_month
    FROM user_activity
)
SELECT
    c.cohort_month,
    COUNT(DISTINCT c.user_id) as cohort_size,
    COUNT(DISTINCT CASE
        WHEN a.activity_month = c.cohort_month THEN a.user_id
    END) as month_0,
    COUNT(DISTINCT CASE
        WHEN a.activity_month = c.cohort_month + INTERVAL '1 month' THEN a.user_id
    END) as month_1,
    COUNT(DISTINCT CASE
        WHEN a.activity_month = c.cohort_month + INTERVAL '3 months' THEN a.user_id
    END) as month_3
FROM cohorts c
LEFT JOIN activity a ON c.user_id = a.user_id
GROUP BY c.cohort_month
ORDER BY c.cohort_month;
```

The query assigns each user a cohort month, uses `LEFT JOIN` to attach monthly activity on `user_id`, and groups by cohort month. Ravi gets one row per cohort with its size and the retained users in months 0, 1 and 3.